**A reply that now arrives in two pieces**

Tomás maintains a coding-tutorial site whose server asks Claude, through the Claude API, for things like "Write a short guide on recursion." His display code has always treated the reply as one simple block of text. After a teammate changes the request so that Claude reasons before answering, the reply no longer has the shape his code expects.

The teammate enabled extended thinking, Claude's feature for working through a problem before the final response. With it enabled, Claude's assistant message becomes a structured response with two parts. First comes a thinking block, which holds the reasoning process. A text block follows it with the final answer, in this case the guide titled "A Guide to Recursion."

Tomás needs to update his code to tell the two blocks apart and take the tutorial from the text block. More complex response handling is one of the known trade-offs of extended thinking.